**Self-check quiz: the Anthropic TypeScript SDK**

Cover the answers and try each question about `@anthropic-ai/sdk`, the TypeScript and JavaScript library for the Claude API.

**1. This code streams Server-Sent Events (SSE). Name two ways to end it early.**

```typescript
const stream = await client.messages.create({
  max_tokens: 1024,
  messages: [{ role: "user", content: "Tell a long story." }],
  model: "claude-opus-5-6",
  stream: true
});
for await (const messageStreamEvent of stream) {
  console.log(messageStreamEvent.type);
}
```

*Answer:* Leave the loop with `break`, or call `stream.controller.abort()`.

**2. A function builds a request for `client.messages.create()` and a second function receives the result. Which types annotate them?**

*Answer:* The request is an `Anthropic.MessageCreateParams` and the result is an `Anthropic.Message`. Hovering over a field in most modern editors reveals its docstring.

**3. Which field of the four-field weather tool is missing from this beta tool definition?**

```typescript
betaZodTool({
  name: "get_weather",
  inputSchema: z.object({ location: z.string() }),
  description: "Get the current weather in a given location"
});
```

*Answer:* `run` is absent. It is the function that performs the tool's work, such as ``run: (input) => `The weather in ${input.location} is foggy and 60°F` ``.

**4. A team tests SDK code on Jest 28 with the `"jsdom"` environment. Is that supported?**

*Answer:* No. Jest 28 meets the minimum version, but the environment must be `"node"`, as `"jsdom"` has no support at this time.

**5. How does the SDK's position on web browsers differ from its position on React Native?**

*Answer:* Browsers are switched off by default to keep API credentials from being exposed. React Native is unsupported at this time. Interest in other runtimes goes into an issue, new or upvoted, on the `anthropics/anthropic-sdk-typescript` GitHub repository.